Token minimization on the Claude API applies to both sides of a request: the input prompt and the expected output. Tokens are the units that a language model counts instead of words. With fewer of them to process and fewer to generate, the response comes back faster. The trimming has to preserve high performance, and a good balance among prompt clarity, output quality and token count might take some experimentation to find.